Which Opus versions can keep a Claude Managed Agents conversation moving while a slow tool runs? The answer is the same set of four on Claude Platform on AWS, Claude Models on Google Cloud (Anthropic managed), and the Claude API. The beta feature involved is async tools, turned on by setting `async_tools` to `{"type": "enabled"}` at session creation. The Opus models listed for it are Claude Opus 4.8, Claude Opus 5, Claude Opus 5.5, and Claude Opus 5.6.